Devon, a product manager, works with Claude in a private Slack channel and in a few public ones. He notices that Claude in the private channel knows workspace notes that were saved from a public channel, yet notes saved in the private channel don't turn up elsewhere. He also wonders whether colleagues in another workspace share one company-wide pool of notes.

This is how memory is scoped in Claude Tag, and it follows different rules from bundles of access, which stack downward. No organization-wide memory exists. Each channel keeps its own notes. Workspace notes saved from public channels are read across that workspace. A private channel reads those workspace notes but writes only to its own store.

So Devon's private channel draws on the workspace notes without adding to them, and there is no shared memory spanning the whole organization.